**`discovery`, the default key source**

`discovery` is the `jwks.type` that a Workload Identity Federation issuer on Claude Platform uses by default. Anthropic reads this document to locate the issuer's public keys:

```text
<discovery_base or issuer_url>/.well-known/openid-configuration
```

The mode fits an identity provider (IdP) that serves a standard OIDC discovery document on the public internet. Set the optional `discovery_base` when the discovery URL differs from `issuer_url`. Most managed providers support this mode, among them EKS, GKE, Cloud Run, GitHub Actions and Entra ID.